`/report-pack`, `/restock` and `/monday-brief` are commands in Anthropic's Small Business plugin, and each has a gate, the condition that must be met before it starts. For `/report-pack`, the gate is any one data connector, or a CSV. For `/restock`, it is Shopify, Square, or a CSV. `/monday-brief` has no gate at all: it needs no connector and degrades gracefully.